# Worked example: two puzzles on one detail page

Priya maintains a repository with a Claude Code cloud scheduled task (formerly a routine, in research preview) that reviews pull requests through a GitHub trigger. Three PRs were opened overnight. She expected three reviews and found none.

She clicks the task in the list to open its detail page, which shows the repositories, connectors, prompt, schedule, API tokens, GitHub triggers, and past runs. **History** has two new rows.

**Puzzle one: the missing row.** Priya goes through the three standard checks for the third PR: whether it comes from a fork, whether it is a draft, and, if the repository is public, whether the author and whoever caused the event both have write access. The PR turns out to come from a fork, and pull requests from forks don't start sessions. Events skipped for any of these three reasons are left out of **History**, which explains why there is no row.

**Puzzle two: two rows, no reviews.** One row ends with **Error**, which the **Status** filter calls **Failed**. The other ends with neither **Error** nor **Cancelled**, so it counts as **Succeeded**. The third possible outcome, **Cancelled**, has the same name in both places.

These labels report how a session ended. They don't say whether Claude did what the prompt asked, so Priya opens the succeeded run and reads its transcript. It shows that a connector tool the prompt relied on was missing. **Succeeded** means only that the session ended without Claude Code reporting a failure. Missing connector tools, blocked network requests, and unfinished work are recorded in the transcript and not on the row. She then opens the failed run to read how that session ended.